The example abbreviation list in Anthropic's clinical-trial-protocol skill (anthropics/healthcare on GitHub) has entries for clinical measures, laboratory values and data handling. ALT is Alanine Aminotransferase, AST is Aspartate Aminotransferase, ANC is Absolute Neutrophil Count and CrCl is Creatinine Clearance. LVEF stands for Left Ventricular Ejection Fraction and QTc for Corrected QT Interval. PK and PD mean Pharmacokinetics and Pharmacodynamics. CRF is Case Report Form, eCRF is Electronic Case Report Form and EDC is Electronic Data Capture.